**Can I treat `timeout` as a deadline for the entire call?**

*I've used the Anthropic TypeScript SDK for a while and always read `timeout: 20 * 1000` as "this promise settles within 20 seconds."*

That reading is off: the limit applies to each attempt separately. When an attempt runs past `timeout`, the SDK retries the request, twice by default. A 20-second setting can thus produce three timed-out attempts, plus the waits between them, before your code sees a failure.

Only when the final attempt also times out does the SDK throw `APIConnectionTimeoutError`. That class extends `APIConnectionError`, so a handler written for `APIConnectionError` matches timeouts as well. To allow just one attempt, turn retries off:

```typescript
const client = new Anthropic({ timeout: 20 * 1000, maxRetries: 0 });
```